A Claude response streamed through the Messages API may run into its `max_tokens` limit or the server timeout before it is finished. A client can then check the `message_delta` event after the stream ends with a stop reason, and resume the stream when that event carries a resumption token. The client should also handle `timeout_error`, which is how the server timeout ends in certain cases. These steps apply to requests that enable Resumable Messages, which is in beta.